The caller value `"code_execution_20260521"` is accepted in a Claude API tool's `allowed_callers` array and is interchangeable with `"code_execution_20260120"`. Whichever of these two code execution tool versions a request declares, it satisfies tools that list either caller. A tool defined with the following line therefore also works in a request that uses the `code_execution_20260120` tool:

```json
"allowed_callers": ["code_execution_20260521"]
```

In response blocks the caller is always tagged `code_execution_20260120`, whichever version the request declared.